**Q: `stop_reason` keeps printing None on my assistant messages (Python Agent SDK). Why?**

That's expected. `AssistantMessage` does declare `stop_reason: str | None = None`, but the value is usually `None`. To learn why a turn stopped, read `stop_reason` from `ResultMessage`, the final message that carries cost and usage information:

```python
async for message in query(prompt="Create a Python web server"):
    if isinstance(message, ResultMessage):
        print(message.stop_reason)
```

Run that fragment inside `async def main()` and start it with `asyncio.run(main())`. The field on `ResultMessage` is also typed `str | None` with a default of `None`, so your code should still tolerate an empty value there.